A customer of a moving-quote app emails support about an estimate that never arrived, and the app's logs hold only a session identifier. The developer wants that run's state and what it cost, and is about to write a lookup query.

The Console session viewer for Claude Managed Agents already answers this. Developers and Admins open it from the Console sidebar under **Managed Agents** -> **Sessions**, and the session list there can be searched by ID. She pastes the identifier and reads the row.

Each row shows the session's ID, name, status, agent, tokens in and out, and cost. To check whether other customers were hit around the same time, she can filter the list by status or by created, then compare rows for the same agent.